# Inside and Outside the Scope of Westlaw Deep Research

The `cocounsel-legal:deep-research` skill in the CoCounsel Legal plugin describes Westlaw Deep Research as an agentic process that mirrors how human researchers work. By its account, the service uses Westlaw's proprietary tools to analyze Westlaw and Practical Law content systematically, searches caselaw, statutes, and administrative decisions, and returns a written report that explains, analyzes, or synthesizes authority.

The skill covers questions answerable from caselaw, statutes, regulations, administrative materials, secondary sources, Practical Law documents, and Current Awareness materials, JD Supra included. Requests on similar topics can land on either side of its boundary.

| Suited to the skill | Not suited | Suggested alternative |
|---|---|---|
| How a statute, regulation, or doctrine is interpreted and applied | What a specific statute, regulation, or treatise says on its own | Traditional search box on Westlaw |
| What authority supports or challenges a position | The full text of a specific document | Traditional search box on Westlaw |
| How courts have ruled on an issue | An exhaustive review of fact patterns ("Find all cases discussing...") | Precision Research on Westlaw |
| The elements or defenses of a claim | Identifying potential causes of action | Claims Explorer on Westlaw |
| The arguments on both sides of an unsettled question | Outcome predictions | None named; out of scope |
| The governing standard in a jurisdiction | Calculations, such as the last possible filing date | None named; out of scope |

Two further exclusions concern the style of searching. Terms and Connectors (boolean) queries are referred to Westlaw's traditional search box, and a user who wants an exhaustive list of results is pointed to Boolean search or Precision Research on Westlaw.